**Q: How do I give Claude for PowerPoint a report to work from?**

Use the plus button in the Claude for PowerPoint add-in to upload the file. Reference files can include a research report, a data export or an internal analysis. Once the file is uploaded, Claude pulls the relevant information out of it and puts that information into properly formatted slides. For example, you could upload an internal analysis of last quarter's sales with the plus button and ask Claude to build slides from the findings that matter for your presentation.